**Code review: `main.tf` for an EFS platform on Google Cloud**

This Terraform change creates storage for Enterprise Frontier Safeguards (EFS, beta), under which a company serving Claude models on Google Cloud (Google managed) to end customers keeps retained prompts and responses in its own bucket. The submitted file:

```hcl
module "anthropic_cms" {
  source           = "./module/cms-setup"
  project_id       = "BUCKET_PROJECT_ID"
  anthropic_org_id = "YOUR_ANTHROPIC_ORGANIZATION_ID"

  buckets = {
    us = {
      name           = "YOUR_BUCKET_US"
      location       = "us-east4"
      endpoint_group = "us"
    }
  }
}
```

**1. Wrong location (blocking).** Each EFS region, meaning a group of endpoints, has a prescribed bucket location. The `us` region (US multi-region) takes `us-west3`. The value `us-east4` belongs to `global`, and `europe-west4` belongs to `eu`. Fix this before applying, because a bucket cannot be relocated or renamed later. Confirm too that the name is globally unique.

**2. `contents` is missing.** Restore `contents = "records_transcripts_cases"` so the team can review possible misuse. With it, the bucket holds Safety Cases, readable text copies of flagged prompts and responses, and records (encrypted copies of prompts and responses).

**3. No output block.** Add:

```hcl
output "anthropic_enrollment" { value = module.anthropic_cms.enrollment }
```

**4. File placement.** Keep `main.tf` next to the `module` folder so that `./module/cms-setup` resolves. The `anthropic_org_id` value comes from the organization settings in the Console.

**5. Services.** Every project holding a bucket or key needs this first:

```bash
gcloud services enable \
  storage.googleapis.com cloudkms.googleapis.com iam.googleapis.com \
  --project=BUCKET_PROJECT_ID
```

After the fixes, run `gcloud auth application-default login`, `terraform init`, `terraform plan -out=efs.plan`, and `terraform apply efs.plan`, in that order.